**Reloading plugins without invalidating the prompt cache (TypeScript Agent SDK)**

Reloading plugins can invalidate a conversation's prompt cache. In interactive Claude Code, `/reload-plugins` checks for this and warns about the cache cost. A TypeScript Agent SDK application on v0.3.268 or later gets the same check by passing `{ holdOnCacheImpact: true }` to `reloadPlugins()`, and a reload that would invalidate the cache is then held and left unapplied. The protection depends on the executable as well. If `pathToClaudeCodeExecutable` points at a Claude Code build earlier than v2.1.268, the option has no effect and the reload goes through.